**Q: Which settings can go in the header of a Claude Code plugin slash command?**

That header is called frontmatter, a YAML block at the top of the command's Markdown file. The frontmatter reference in `example-command.md`, part of the example-plugin in anthropics/claude-plugins-official, lists four supported fields: `description`, `argument-hint`, `allowed-tools` and `model`. They set, in order, the text shown in /help, the argument hints shown to the user, the pre-approved tools, and a model override. The example command's own header uses three of the four and leaves out `model`:

```yaml
---
description: An example slash command that demonstrates command frontmatter options (legacy format)
argument-hint: <required-arg> [optional-arg]
allowed-tools: [Read, Glob, Grep, Bash]
---
```